**When do I edit earlier messages and when do I append? Our Claude Opus 5.5 agent does both, half of it by accident.**

Append, and treat the transcript as the source of truth. Under preserved thinking in the Claude API, each `thinking` block's `signature` records the `system` prompt, `tools` and earlier messages, so changing any of them invalidates the reasoning after that point.

Sort your edits into two groups. Accidental ones, such as a lossy round trip through your own message types, get removed outright. Deliberate ones get rewritten in append-only form, the same shapes Anthropic's own agent products use: whatever the model needs to learn later goes at the tail of the conversation and never into the head. A directory change, for example, becomes a new message reading "Primary working directory: /repo/worktrees/x (was /repo)".